The settings screen for a florist's event-quote generator is being designed, and the mockup has three inputs for agent spending: a cap type dropdown, a currency dropdown and an amount. The developer needs to know which choices belong in each.

Only the amount varies. A session budget in Claude Managed Agents (beta), passed as `budget` when the session is created, has this shape:

```json
{"type": "limit", "max_list_cost": {"amount": "125", "currency": "USD"}}
```

The `type` is always `limit`, and `USD` is the only currency currently supported, so both dropdowns can go. The `amount` is a whole number of US cents written as a string, which makes this example a $1.25 cap on the session's list cost, its consumption priced at public list rates. If the florist types dollars into the form, the code converts them to cents before sending.